# Questions and Answers on Design Trade-offs in srt for Windows

These answers concern the Windows (alpha) implementation of Anthropic Sandbox Runtime (`srt`), which runs sandboxed commands as the `srt-sandbox` account.

**Why is `filesystem.allowWrite` not enough to limit writes under an ordinary token?**
The sandbox account is a member of `BUILTIN\Users`. With an ordinary token it could write wherever `Users` / `Authenticated Users` may write, such as `PATH` directories outside `Program Files`, trees on data drives and directories created under `C:\`, no matter what `allowWrite` says. The sandboxed process runs under a write-restricted token so that those group rights do not apply.

**What does the restricted token break?**
It breaks clients that use Schannel, the Windows TLS stack. Windows gives no TLS credentials to a restricted token, so the HTTPS handshake cannot complete. The affected tools are `winget`, `System32\curl.exe`, PowerShell's `Invoke-WebRequest` and `Invoke-RestMethod`, .NET `HttpClient` (and with it `dotnet restore` / NuGet), and any other tool built on WinHTTP, WinINet or Schannel. That last group includes git with `http.sslBackend=schannel` and cargo, whose bundled libcurl uses Schannel on Windows.

**Can those tools be made to work in the sandbox?**
They cannot. The only course is to run them outside the sandbox.

**Why does `reset()` leave write access on an `allowWrite` root?**
Granting a directory writes an access entry that Windows copies to each file beneath it, so the time grows with the tree, and undoing the grant takes as long again. A root is therefore granted once, on first use, and kept. Later calls to `initialize()` read one access list per root.

**What happens to deny rules under a kept root?**
`denyRead` and `denyWrite` entries beneath it are kept too. Later sessions add to them but do not remove them.

**Can a sandboxed program change permissions on its own files there?**
It cannot change the permissions of files it creates under a kept root.